Students in an online piano-tuning course ask a tutor bot about their lessons. Its developer has set aside an afternoon to draft instructions on when and how the bot should reference lesson text.

No such instructions are required. When lessons reach the Claude Messages API as `search_result` blocks with citations enabled, `claude-opus-5-6` cites them automatically, and the citations appear on the response's text blocks that draw on the lessons. This holds whether the blocks come from a tool call or sit in the user message. The plain question is enough:

```python
client = Anthropic()

response = client.messages.create(
    model="claude-opus-5-6",
    max_tokens=1024,
    messages=[{"role": "user", "content": [
        {
            "type": "search_result",
            "source": "kb://lesson-04",
            "title": "Setting the Temperament",
            "content": [{"type": "text", "text": "Begin from the reference A."}],
            "citations": {"enabled": True},
        },
        {"type": "text", "text": "Which note do I start from?"},
    ]}],
)
```

One exception: a prompt asking for only JSON might yield few or no citations.